Effort sets how many tokens Claude spends on a response. It gives a developer a way to exchange depth for speed and cost without moving to a different Claude model. Effort also changes how readily and how deeply Claude thinks, meaning how much it reasons before answering. Raise it when answers are shallow, and lower it when routine requests cost too much or take too long.